**Who enforces the rules on a tool I wrote myself?**

*Chatty question, sorry! I built a little inventory-update tool for my agent and I also run an MCP server. I assumed Anthropic's security settings wrap around both. Do they?*

They don't. The security settings of Claude Managed Agents (beta) leave three areas to you: custom tools, your MCP servers, and self-hosted infrastructure.

For your inventory tool, the reason is location. A custom tool executes in your application, not in the sandbox or on Anthropic's servers. You can give it a permission policy, but that policy limits the tool only when your code acts on the outcome of each call. If your application updates the inventory regardless of that outcome, the policy has not limited anything. Your own code is the other limit on the tool.